Identical Ruby code for a choir's rehearsal-notes app finds its Google project on one machine and not on another. Neither machine has a project variable set, and the two use different kinds of Google credentials.

The app uses `Anthropic::GoogleCloudClient.new`, the beta Ruby client for Claude Models on Google Cloud (Anthropic managed), the Anthropic-operated Claude API reached through a Google Cloud project. The client looks for the project ID in `ANTHROPIC_GOOGLE_CLOUD_PROJECT`, then in `GOOGLE_CLOUD_PROJECT`. If both are unset, it takes the project reported by Application Default Credentials, the Google mechanism from which the client gets its access token. That last fallback works only when the credential type carries a project, which can explain the difference between the machines.

Naming the project removes the dependence on credential type:

```bash
export ANTHROPIC_GOOGLE_CLOUD_PROJECT="choir-notes"
```

Passing `project` to the constructor also works, and it wins over the environment.